Each request from a Spanish-practice app goes to the Claude Messages API with a short set of approved news sites attached. The team is now rebuilding the tutor as a long-lived agent and asks where that set belongs.

The field names stay the same; the location changes. With the Messages API, `allowed_domains` or `blocked_domains` is set on the `web_search` or `web_fetch` tool in the request. With Claude Managed Agents (beta header `managed-agents-2026-04-01`), those fields go on the agent toolset, in the `configs` entry for each tool, and every list is capped at 64 domains. In the Python SDK:

```python
agent = client.beta.agents.create(
    name="News Tutor",
    model="claude-opus-5-6",
    tools=[
        {
            "type": "agent_toolset_20260401",
            "configs": [
                {"name": "web_search", "allowed_domains": ["noticias.example.com"]},
                {"name": "web_fetch", "allowed_domains": ["noticias.example.com"]},
            ],
        }
    ],
)
```

A list longer than 64 entries has to be trimmed before the move.